**Q: If I analyze the same ticker twice in the research-desk workshop, the second run should build on the first one, correct?**

Correct, and Act 3 asks you to try exactly that. In this Claude Managed Agents workshop from Anthropic's cwc-workshops repository, each filing analyst session mounts a shared memory store, `desk-memory`, and writes a note about the company it analyzed. Run the same ticker again and read the new session's first events: the analyst finds its own previous note and updates it instead of starting over. The workshop presents this as the memory store doing its job.